**Code review: a hand-written Role for cma-dispatcher on the claim path**

`cma-dispatcher` gives each Claude Managed Agents (CMA) session a Kubernetes sandbox pod. This change targets `-claim-mode sandbox_claim`, where the dispatcher creates a SandboxClaim per session. Three of the proposed rules:

```yaml
- apiGroups: ["extensions.agents.x-k8s.io"]
  resources: ["sandboxclaims"]
  verbs: ["create", "get", "list", "watch", "delete"]
- apiGroups: ["agents.x-k8s.io"]
  resources: ["sandboxes"]
  verbs: ["get", "list", "watch"]
- apiGroups: [""]
  resources: ["pods"]
  verbs: ["get", "list"]
```

**On `sandboxclaims`:** `patch` is missing. The full set is create, get, list, watch, delete and patch. On this path the claim is the session handle, the object through which the dispatcher tracks a session, and `patch` on it is for the `anthropic.com/last-active` annotation. The `-retention-days` rule reads that annotation to decide whether a suspended claim is old.

**On `sandboxes`:** this rule also needs `patch`, giving get, list, watch and patch. Suspending and resuming a sandbox are both done with that verb. There is no need to add create or delete, which the claim path does not require on this resource.

**On `pods`:** please add `watch`. It is how the dispatcher learns that a pod's `worker` container has exited.

Corrected rules:

```yaml
- apiGroups: ["extensions.agents.x-k8s.io"]
  resources: ["sandboxclaims"]
  verbs: ["create", "get", "list", "watch", "delete", "patch"]
- apiGroups: ["agents.x-k8s.io"]
  resources: ["sandboxes"]
  verbs: ["get", "list", "watch", "patch"]
- apiGroups: [""]
  resources: ["pods"]
  verbs: ["get", "list", "watch"]
```

These three rules are only part of the claim path's needs. The warm-pool rule and the `system:auth-delegator` ClusterRoleBinding are required too.